A student club president wants to rehearse Agent Battle, the Claude Managed Agents Minecraft workshop in anthropics/cwc-workshops, with three friends tonight. She has a laptop and no account with any cloud provider.

Hosting option D needs no cloud account at all. The `host.sh` script, in the `agent-battle` directory one level above `event`, runs the event server on the current machine behind a cloudflared quick-tunnel, which supplies its public URL. From `event` it is `../host.sh`.

The setup works, with one weakness: the URL changes if the tunnel ever dies. That is the failure mode the whole Agent Battle architecture exists to avoid. The script is therefore meant for practice or as a day-of emergency fallback. It suits her rehearsal, and for the real event Fly.io, with its stable URL, is the recommended host.